**I manage several channels and report on them regularly. Does Windsor.ai for Social Media give any performance numbers, or is it purely a publishing tool?**

It reports as well as publishes. In its Claude marketplace listing, the Windsor.ai for Social Media plugin says it reports on metrics that include reach, views, engagement, follower growth and Reels watch time. The last of these concerns Reels, the Instagram short-video format that the plugin can also publish. Reporting sits alongside the plugin's other listed functions: publishing organic (unpaid) posts and responding to comments, replies and reviews, all from Claude through Windsor.ai.